**My old pin was `httpx>=0.27`. For anthropic 1.x I just rename it to `httpx2>=0.27`, right?**

Rename the package, but don't carry the specifier over. `httpx2`, the maintained `httpx` fork that the `anthropic` Python SDK 1.x uses, has a version line of its own that begins at 2.0. A bound like `>=0.27` describes releases of the old `httpx` package. Write this:

```text
httpx2>=2.0
```

You can also match the `httpx2` version that was resolved when you installed `anthropic`. To see the published versions, run:

```bash
pip index versions httpx2
```

Declare `httpx2` when your project's modules import it directly. Otherwise it already comes in as a dependency of the SDK.